**`cli_path` and the bundled Claude Code CLI (Claude Agent SDK for Python)**

`cli_path` is an option of `ClaudeAgentOptions` that specifies a custom path to the Claude Code CLI (command-line interface). It is optional, since the `claude-agent-sdk` package already bundles the CLI and the SDK uses that copy by default. Setting it suits developers who prefer a system-wide installation or a specific version.

```python
options = ClaudeAgentOptions(cli_path="/path/to/claude")
```

Claude Code can also be installed separately with `curl -fsSL https://claude.ai/install.sh | bash`.